The four **AWS SSO** fields configure AWS sign-in, through IAM Identity Center, for Claude Desktop on 3P with Claude Platform on AWS:

- **AWS SSO start URL** (`inferenceBedrockSsoStartUrl`) is the AWS access portal address, such as `https://d-xxxxxxxxxx.awsapps.com/start`.
- **AWS SSO region** (`inferenceBedrockSsoRegion`) is the region where IAM Identity Center is turned on, and it can differ from **Workspace region**.
- **AWS SSO account ID** (`inferenceBedrockSsoAccountId`) is the account's 12-digit ID.
- **AWS SSO role name** (`inferenceBedrockSsoRoleName`) is the permission set's name, such as `ClaudeInference`.

This method needs all four.